**Annotated snippet: is Claude on in this channel?**

The Python SDK code below asks the Claude Tag API (beta, Claude Enterprise organizations only) whether Claude is enabled in one Slack channel. It expects an Enterprise Admin API key with the `read:claude_tag` scope in `ANTHROPIC_API_KEY`.

```python
import anthropic

client = anthropic.Anthropic()

channel = client.beta.organization.claude_tag.slack_channels.retrieve(
    "slch_011CZkZmRt4vNq8sHbYw2KdX",
    include_inherited=True,
)

print(channel.settings.enabled)
```

**What `include_inherited=True` does.** It combines the channel, its workspace and the Slack defaults (organization-wide values set in claude.ai) into the settings that apply.

**When there is no ID to pass.** The `slch_` ID comes from a lookup by Slack ID; in an Enterprise Grid, also try the Grid's ID. If nothing is found, read the workspace with inherited values instead. A channel that isn't set up doesn't appear in the API's lists and stores no settings of its own, so it follows its workspace. The workspace's values answer the question for such a channel.

**When the output is `False`.** For a channel shared across workspaces in an Enterprise Grid, `False` isn't proof. The same channel can have Claude turned on under another workspace, and Claude can be on for that reason.

**When printing other fields.** Swapping in `channel.settings.instructions` or another setting carries a related warning. In a Grid-shared channel, Claude might use only the Slack defaults, so a value that the channel or workspace sets can be present in the response without governing what Claude does.

A script built on this snippet therefore needs two branches besides the normal one: a fallback to the workspace when the channel isn't set up, and a caveat on the result when the channel is shared across Grid workspaces.